A researcher is working in a Claude Code cloud session when a message names her lab's Linux workstation and continues:

```
its settings require a command sandbox, and none is available there
```

She is tempted to look for a switch inside the cloud session, but the missing piece is on the named machine. Its settings call for a command sandbox, and that computer has none available. The fix has two steps, and both happen on the Linux computer that the message names. First, set up the sandbox prerequisites on it. Second, restart Claude Code there. The researcher signs in to the workstation, completes the sandbox prerequisites, and restarts Claude Code on that machine before returning to her task.